**I write web UIs all day. Is the click handler on a Claude Code mod button `onClick`?**

The prop is `onPress`. In a Claude Code mod, which builds its interface from elements, a `Button` element runs the callback you pass as `onPress`. This example uses an empty function as a stand-in for your own callback:

```javascript
const noop = () => {}

Button({ key: 'save', label: 'Save', onPress: noop })
```

That is the default form, and a terminal pane draws its label, Save, in brackets. `Button` is one of three controls, along with `Input` and `Select`. The user moves between controls with Tab and uses the one that has the focus.